Residents of an apartment complex ask a laundry-room app which dryers are free. The developer described a `get_dryer_status` function to Claude through the Claude API, yet the function never runs and the resident never gets an answer.

The missing piece is on the application's side. `get_dryer_status` is a user-defined tool, and the Claude API does not execute those. When Claude uses one, the response contains a `tool_use` block carrying the input, and the app has three steps to take:

1. Execute `get_dryer_status` with the input from the `tool_use` block.
2. Send the output back in a `tool_result` message.
3. Continue the conversation so that Claude can answer the resident.

Server-side tools work differently. The code execution tool, for example, runs on Anthropic's infrastructure, so an app that declares it has nothing to execute client-side.